**`run` in Claude Approvals**

`run` is an optional key in the Claude Approvals policy file, `.claude/approvals.yml`. It sets whether a rule's own classifiers, such as `claude/code_review`, start in turn or together. The value `sequential` starts them in turn and `parallel` starts them together. Written at the top level, `run` is the default for that file's rules, and it is `sequential` when omitted. A rule follows the file's value unless it carries a `run` key of its own.

```yaml
version: 1
run: parallel
```